**GitHub Action or slash command: two ways to run a Claude security review**

The README of anthropics/claude-code-security-review describes two forms of security review. One is the Claude Code Security Reviewer, a GitHub Action that runs on pull requests. The other is `/security-review`, a slash command run within Claude Code. According to the README, the command provides the same security analysis capabilities as the GitHub Action workflow, so the differences lie in where and how each one runs.

| | GitHub Action | `/security-review` |
|---|---|---|
| Where it works | In a GitHub Actions workflow | Directly in the Claude Code development environment |
| How you get it | Follow the README's Quick Start guide | Claude Code ships it by default |
| What it reviews | For PRs, only the changed files | All pending changes |

Setting up the action means adding the Quick Start workflow to `.github/workflows/security.yml` and supplying the required `claude-api-key` input. After that, the action takes care of all of its dependencies automatically. Findings are posted as review comments on the specific lines of code concerned.

The slash command is used by running `/security-review`, which carries out a comprehensive security review of every pending change.

Two cautions in the README apply to the action. It is not hardened against prompt injection attacks and should be used only on trusted PRs. The README also recommends the Claude Security plugin's GitHub Action in its place.